Thinking titles, a beta feature of the Claude Messages API, are status lines that describe what Claude is working on as it reasons. Enabling them takes three steps: stream the request, set `thinking.display` to `"titles"`, and send the `thinking-display-titles-2026-12-01` beta header. This Python SDK example does all three with Claude Opus 5.6:

```python
client = anthropic.Anthropic()

with client.beta.messages.stream(
    model="claude-opus-5-6",
    max_tokens=16000,
    betas=["thinking-display-titles-2026-12-01"],
    thinking={"type": "adaptive", "display": "titles"},
    messages=[
        {
            "role": "user",
            "content": "In five steps, plan a no-downtime move of a 2 TB orders table.",
        }
    ],
) as stream:
    for event in stream:
        match event.type:
            case "thinking":
                print(event.thinking, end="", flush=True)
            case "text":
                print(event.text, end="", flush=True)
```